Keeping an onboarding guide current without handing out a new link is the aim of one example that Anthropic gives for Claude Artifacts. A benefits deck and process docs in Google Drive supply the material. The update happens on request: after the benefits deck changes, the user asks Claude to revise the guide, and the link stays the same for everyone. The tool behind this example is Claude Docs.